**Q: I'm building a general helper on Claude Managed Agents, and people could ask it anything. Should I give it internet tools in case they come up?**

No. An open-ended or general-purpose job is not a reason to enable the web tools in Claude Managed Agents. Leave both off until the job names something that needs one.

The two tools in `agent_toolset_20260401` do different things: `web_search` finds pages, while `web_fetch` reads a URL. If the helper later gets a concrete duty, such as reading a link that a user pastes, enable only the tool that duty requires by setting `enabled: true` in the toolset's `configs`:

```yaml
type: agent_toolset_20260401
configs: [{name: web_fetch, enabled: true}, {name: web_search, enabled: false}]
```

Keep both entries listed, since a bare toolset enables both web tools.